The sync interval option of `EnvironmentWorker`, the SDK worker for self-hosted Claude Managed Agents sandboxes (beta), is the minimum time between memory store syncs, and each SDK expresses it differently. For a 10-second interval, the values are these:

| SDK | Option | Value |
| --- | --- | --- |
| Python | `memory_sync_interval` | `10` |
| TypeScript | `memorySyncIntervalMs` | `10_000` |
| Go | `MemorySyncInterval` | `10 * time.Second` |

Python counts plain seconds, so the same number can't be copied unchanged into TypeScript or Go code.